**Merging chunk summaries into one structured legal summary**

The last step of meta-summarization asks Claude to turn many chunk summaries into one consistently structured result. In a Python SDK example using `claude-opus-5-6`, the prompt lists the key aspects again, wants bullet points nested in section headers such as `<parties involved>`, marks missing information "Not specified", and forbids a preamble. The joined summaries sit inside `<chunked_summaries>` tags, as this condensed prompt shows.

```python
final_summary_prompt = f"""Combine these summaries into a coherent overall summary:
<chunked_summaries>
{"".join(chunk_summaries)}
</chunked_summaries>
Focus on these key aspects:
{details_to_extract_str}
Provide bullet points nested within the XML header for each section, such as <parties involved>.
If any information is not explicitly stated in the document, note it as "Not specified". Do not preamble.
"""

response = client.messages.create(
    model="claude-opus-5-6",
    max_tokens=16000,
    system="You are a legal expert that summarizes notes on one document.",
    messages=[{"role": "user", "content": final_summary_prompt}],
)
```